The Claude Code Champion kit is a playbook written for engineers who advocate Claude Code internally, that is, inside their own organization. Its intended reader is the engineer who promotes Claude Code to colleagues and encourages a team to take it up. As a playbook, the kit gives that engineer guidance for the work of advocacy.